A pinned plugin, in the Claude Enterprise Plugins API, is one whose served version has been fixed by a choice, shown on the plugin object as `"served_version_pinned": true`. Uploading to such a plugin with `POST /v1/organizations/plugins/{plugin_id}/versions` stores the new version and nothing more. Members are not served it until someone chooses it as the served version, for example by setting `served_version_id` with `POST /v1/organizations/plugins/{plugin_id}`.